An agent loop built for computer use on Claude Sonnet 5, Claude Opus 5, or Claude Opus 4.1, 4.5, 4.6, 4.7 or 4.8 needs updating when it moves to Claude Opus 5.6. The reason is the toolset that the new model requires, which changes how the loop works. Keeping an older tool version is not a way around this, since Claude Opus 5.6 can reject such a Messages API request with a 400 error. The toolset to declare is `computer_toolset_20260801`.